**`/btw` overlay and detaching (Claude Code v2.1.257)**

The `/btw` overlay in an attached Claude Code background session stopped blocking the `←` key in v2.1.257. From that release, `←` detached from the session while the overlay was open, even mid-answer, and the overlay reopened on the next attach. Earlier versions didn't detach on `←` as long as the overlay was showing. Attaching means entering a background session's full conversation from its row in agent view, the research-preview screen opened with `claude agents`; detaching leaves that conversation while the session keeps running.